**Our cloud provider doesn't offer Sonnet 5 yet, and I've read that auto mode depends on it. What reviews my actions in that case?**

Claude Code switches to a fallback model. Auto mode's classifier, the model that checks actions instead of asking you, normally runs on Claude Sonnet 5 or on the model set in `ANTHROPIC_DEFAULT_SONNET_MODEL`. If that model isn't available from your provider, or a model policy excludes it, the classifier runs on your session's own model. In a Fable session, the fallback is an Opus model.

A model you choose through `CLAUDE_CODE_AUTO_MODE_MODEL` is treated differently: if your provider can't serve it, the checks fail and Claude Code denies each action it checks.